**`mcpdo auth/show`**

`mcpdo auth/show <url>` is the `mcpdo` command for inspecting MCP Inspector auth state. Given the URL of a Model Context Protocol (MCP) server, it prints the decoded claims of that server's OAuth access token. The token itself is never part of the output; only its decoded claims are shown.

```bash
mcpdo auth/show https://api.example/mcp
```